**TypeScript: adding user and tenant IDs to Agent SDK telemetry**

*In the TypeScript Claude Agent SDK, can I pass an `env` object containing only the user attributes and have it merged with my process environment?*

No. In TypeScript, `options.env` replaces the inherited environment entirely, so spread `...process.env` into it. Put the user and tenant in `OTEL_RESOURCE_ATTRIBUTES`, alongside your OpenTelemetry exporter configuration:

```typescript
const options = {
  env: {
    ...process.env,
    // ... exporter configuration ...
    OTEL_RESOURCE_ATTRIBUTES: `enduser.id=${encodeURIComponent(request.userId)},tenant.id=${encodeURIComponent(request.tenantId)}`,
  },
};
```

The `request` variable is your web framework's incoming request object, assumed to carry both IDs. Passing these options on each `query()` call attaches the requesting user and tenant to every span and event from that request. Keep `encodeURIComponent` around each value, since the variable reserves commas, spaces, and equals signs.